# Worked example: an attended Cowork task after Claude Desktop v18.35363.2

Dana's company deploys Claude Desktop with a third-party provider and has `builtinBrowserEnabled` on. Her computer received v18.35363.2, released on 2026-12-04. She asks Claude in Cowork to collect entries from the team's private wiki and stays at her desk while it works.

**Setting up.** With the task open, Dana looks for the model picker and finds it in a row under the message box, where this release moved it. The folder and permission pickers of a Cowork task share that row.

**Browsing.** Dana had added the wiki to Allowed sites in Settings. Claude moves through the site without asking at each step, a change that this release made. Three conditions hold together here: the built-in browser is on, she attends the task, and the private site is on her allowed list. Had her administrator set `mcpPersistentAlwaysAllowEnabled` to `false`, the prompts would have stayed, and her saved approvals in Chat and Cowork would have ended too.

**Approving.** Another step raises an approval card. Out of habit Dana presses Enter, which doesn't approve it. On most Cowork approval cards, the release dropped plain Enter and the number keys as shortcuts. She presses Ctrl+Enter on her Windows laptop to allow the action once. A colleague on macOS would press Cmd+Enter, and Esc declines on either system.

**A renamed tool.** Later, one of her connectors renames its tools. Dana sends her next message and the new names are picked up. That is the usual result since this release changed connector calls, though not a guaranteed one.